**The `Console.ReadLine()` chat loop in the C# MCP client**

`Console.ReadLine()` drives the chat loop of the C# example client for the Model Context Protocol (MCP). Each line it returns becomes a query for Claude, with two exceptions. Empty or whitespace-only input causes a new prompt, and `exit`, compared case-insensitively, ends the loop. `PromptForInput()` is the client's helper that prints "Enter a command (or 'exit' to quit):" and a `> ` marker.

```csharp
PromptForInput();
while(Console.ReadLine() is string query && !"exit".Equals(query, StringComparison.OrdinalIgnoreCase))
{
    if (string.IsNullOrWhiteSpace(query))
    {
        PromptForInput();
        continue;
    }

    // send query to Claude and print the reply

    PromptForInput();
}
```